# The policy-drafting Skill in Anthropic's Employment Counsel Plugin

Anthropic's GitHub repository anthropics/claude-for-legal includes a plugin called employment-legal, built for in-house employment law work. One of its skills, `policy-drafting`, invoked as `/policy-drafting`, drafts an employment policy and adds state supplements wherever the law differs across the company's jurisdictional footprint, meaning the states and countries where it has employees. The skill takes a policy topic as its argument, such as 'remote work', 'parental leave' or 'PTO'. It is intended for requests like "draft a [topic] policy", "we need a policy on" or "update our [topic] policy", and for cases where a user names a policy gap.

The reasoning behind the skill is that a policy suited to California may be wrong, or simply unnecessary, in Texas. Its answer is one core policy for the whole company, supplements for places where the footprint demands different rules, and flags on any law that is currently shifting.

Claude is told to start by reading `~/.claude/plugins/config/claude-for-legal/employment-legal/CLAUDE.md`, which holds the footprint and the handbook's location and format. Five steps follow: scoping the policy, scanning the jurisdictions, drafting the core policy, writing state supplements and cross-checking the result.

The skill's limits are stated explicitly. It drafts but does not approve, since approval belongs to a human. It does not roll the policy out, because telling employees about it is an HR workflow. It covers only jurisdictions in the footprint and should be run again if the footprint grows. After approval, the policy passes to the handbook-updates skill, which compares it with the current handbook and flags what changes.